To identify audio, video, screen share, transcript or chat in Zoom RTMS, a developer uses powers of two. Audio is 1 (`0x01`), video is 2 (`0x01 << 1`), screen share is 4 (`0x01 << 2`), transcript is 8 (`0x01 << 3`) and chat is 16 (`0x01 << 4`). A sixth flag, 32 (`0x01 << 5`), stands for all media. Their names are `AUDIO`, `VIDEO`, `DESKSHARE`, `TRANSCRIPT`, `CHAT` and `ALL`. The RTMS data types reference in the Zoom plugin's `rtms` skill, kept in the anthropics/knowledge-work-plugins repository, groups them under the enum `MEDIA_DATA_TYPE`.